**Q: When a customer is actually chatting with J.Crew's Style Advisor, which Claude models are doing the work?**

Two models share each conversation in Style Advisor, the AI stylist J.Crew launched on JCrew.com on November 12, 2026. Claude Sonnet 5.5 plays the role of the stylist and decides each step of the response. Claude Haiku 5.5 handles quick, focused tasks so that Style Advisor answers quickly. The other two models in the project belong to the build stage: J.Crew's product team planned the stylist's reasoning with Claude Fable 5.1 and built the working prototype with Claude Opus 5.5 in Claude Code.